**The Managed Agents session stream ends in `/events/stream`, so a thread's stream should be `/threads/{tid}/events/stream`, right?**

The analogy doesn't carry over, and that path does not exist. In Claude Managed Agents, a session thread (a subagent's thread, for example) has its own Server-Sent Events stream at a URL with no `events` segment:

```
GET /v1/sessions/{sid}/threads/{tid}/stream
```

The `/events/stream` suffix is for the session level only, as in `GET /v1/sessions/{id}/events/stream`. A wrong path comes back as a 404. Thread endpoints are also beta-gated, so if the corrected URL still returns 404, check that your request includes the managed-agents beta header and that both IDs are right.